**Can Claude still refuse when I force a JSON schema?**

*I figured a schema leaves Claude no way to say no, so every HTTP 200 should be valid JSON for me. True?*

False. Claude retains its safety and helpfulness properties when you use structured outputs on the Claude API. When it refuses for safety reasons, three things hold:

- The status code is 200, and the response has `stop_reason: "refusal"`.
- The generated tokens are billed to you.
- The output might not match the schema, since the refusal message takes priority over schema constraints.

A 200 status alone doesn't show that you got usable JSON. Check that `stop_reason` is `end_turn` before you parse.